**Advisor, `opusplan`, subagents and `/model` in Claude Code**

Claude Code has four ways to combine model strengths, and they differ in when the stronger model runs:

* **Advisor tool** (deprecated): at decision points mid-task. Claude calls it when it needs guidance.
* **`opusplan`**: during plan mode, within `opusplan` limits, followed by a switch to Sonnet for execution. It starts when you enter plan mode.
* **Subagents with `model` set**: for the entire delegated subtask. Claude delegates, or you invoke the subagent.
* **`/model`**: from the next request onward, once you switch models.